`Mcp-Param-{Name}` headers carry tool parameter values on the Streamable HTTP transport under Model Context Protocol (MCP) SEP-2243, created 2026-02-04. Plain ASCII strings go into them unencoded, including strings whose only spaces are internal. The values `"us-west1"` and `"us west 1"` produce:

```http
Mcp-Param-Region: us-west1
Mcp-Param-Region: us west 1
```

An empty string, `""`, yields a header with an empty value, `Mcp-Param-Name: `. The SEP has Final status and is kept as a historical record; the current MCP specification is authoritative.